**Why `Enter` sends the prompt while a command list is open in Claude Code**

Suppose you type `run the tests, then /com` in Claude Code and a list of matching commands appears with nothing selected. Pressing `Enter` at that point submits the text unchanged, because no row has the highlight. `Tab` takes the first match, while the arrow keys followed by `Enter` pick a specific row. Mid-prompt command completion behaves this way in fullscreen rendering.